**Q: Which function in the synthetic test data notebook actually hits the API, and what does the request look like?**

That is `get_test_data(prompt_template, examples, custom_planning=None)`, a Python helper in the Claude Cookbook notebook. It first calls `format_prompt_template_for_synth_evals` to build the meta-prompt, the instructions asking Claude to write a test case. The result goes out as a single user message through the `anthropic` Python SDK, and the function returns Claude's text.

```python
CLIENT = anthropic.Anthropic()
MODEL_NAME = "claude-sonnet-5-5"

synth_eval_prompt_ready = format_prompt_template_for_synth_evals(prompt_template, examples)
messages = [{"role": "user", "content": synth_eval_prompt_ready}]
response = CLIENT.messages.create(
    max_tokens=8000,
    messages=messages,
    model=MODEL_NAME,
)
message = next(block.text for block in response.content if block.type == "text")
```

Leaving `custom_planning` as `None` sends the meta-prompt unchanged.